# Briefing for owners: four review habits the Small Business plugin warns against

Anthropic's Small Business plugin has a review-reputation skill that guides Claude in drafting public replies to customer reviews. Several of its rules target mistakes that an owner can make while handling those replies.

**Waiting too long.** The skill advises answering a negative review within a couple of days. A prompt answer shows a business that is paying attention. Identical wording posted a month afterward reads as damage control.

**Taking only the compliment.** A mixed review contains both praise and a complaint. Owners tend to respond to the praise and leave the rest, the skill notes, and readers see that as ducking. The remedy is an honest answer to each half.

**Approving in bulk.** Claude is to bring drafts forward for approval one at a time. The skill's warning is that signing off on eight public responses in a batch is how a wrong one ends up live.

**Counting on removal.** Asking a platform to take a review down is worthwhile only if the review clearly violates that platform's rules. The qualifying cases the skill lists are a review of the wrong business, a review with no actual transaction behind it, personal attacks, and an obvious conflict of interest. The skill tells Claude to lay out for the owner what the platform's bar actually is, to say that most requests get declined, and to point out that a calm public reply usually achieves more than a removal fight. It also bars Claude from ever telling the owner that a review will be removed, since the outcome rests with the platform.